**Q: With so many more people using AI on the job, I assume Anthropic considers the payoff for businesses a settled matter. Correct?**

No. In "Building AI agents for the enterprise," published April 30, 2026, Anthropic called the gains in workplace adoption significant but said a question still loomed. It asked: "will AI produce lasting advantages or incremental gains that plateau within a quarter?" The adoption gains it had in mind came from the September 2025 Anthropic Economic Index, which found that 40 percent of U.S. employees reported using AI at work, compared with 20 percent in 2023. Anthropic treated the durability of the advantage as open even with those figures.